**We revoked the leaked setup token on our Claude Enterprise MCP tunnel within the hour. That undoes anything the holder did, right?**

It doesn't. Up to the moment of the revoke, whoever held the setup token could add a certificate authority (CA) to the tunnel or revoke one. A CA added during that window stays active after the token is revoked.

For that reason the leak response continues with a check of the tunnel's certificates and tokens. The engineer who runs the tunnel stack lists the CAs that should be there. An Owner then compares the list with **Certificates** on the tunnel's page and checks each token. That comparison shows whether an unknown CA appeared or your own CA was revoked.